`cmek_not_ruled_out` is a status `400` Bundle error in the Claude Tag API (beta, Claude Enterprise organizations only). It is returned when the organization uses customer-managed encryption keys (CMEK), is approved for them, or has a setup in which Anthropic can't rule them out. The refused changes match those of `cmek_operation_unsupported`: adding repositories or plugins, and adding or updating credentials or domain entries. The Anthropic account team can say what the organization can change.